A code reviewer on a museum's audio-guide team spots what looks like an inconsistency. The internal demo script connects to the event feed and then submits the curator's request. The production service submits the request first and begins listening second. She proposes one shared helper with a single order.

Both files are correct, because the two TypeScript patterns for custom tools in Claude Managed Agents need opposite ordering.

The basic streaming loop opens the stream before the `user.message` event is sent:

```typescript
const stream = await client.beta.sessions.events.stream(session.id);
// send the user.message after this line
```

The reference custom tool loop, the sturdier pattern that survives reconnects and restarts (`@anthropic-ai/sdk` 1.19.0 or later), is started only after the `user.message` has been sent. It reads the session's history on startup and ends at once if the last turn there is over, so starting it early can make it exit.